**To find the vault I created most recently in Claude Managed Agents, do I have to fetch everything and take the last item?**

Look at the other end. Vault lists come back newest first, so the most recent vault is at the top of the first page. Results are paginated, which means one response isn't necessarily the complete set; older vaults sit on later pages. Lists of the credentials stored in a vault follow the same rules: paged, from newest to oldest. One wrinkle is that archived records are excluded unless you pass `include_archived=true`, so by default the top item is the newest non-archived one. Vaults are a beta feature.